**`bundles.domains.update` for Claude Tag (Anthropic TypeScript SDK, beta)**

`client.beta.organization.claudeTag.bundles.domains.update` modifies an existing domain of a Claude Tag bundle. It accepts `domainID` and then an object of parameters. The HTTP method is POST, sent to /v1/organizations/claude_tag/bundles/{bundle_id}/domains/{domain_id}, and the value returned is a `BetaClaudeTagBundleDomain`. Like the other bundle domain methods, it sits in the SDK's beta namespace.

```ts
// POST /v1/organizations/claude_tag/bundles/{bundle_id}/domains/{domain_id}
// -> BetaClaudeTagBundleDomain
client.beta.organization.claudeTag.bundles.domains.update(domainID, { ...params })
```